Deep into a forty-message sizing conversation, a running shoe brand's chat assistant drops its upbeat coach voice for flat, formal paragraphs. Then, asked about wide feet, it names another company's model. The developer, who runs the assistant on the Claude API, hears about both from the marketing team.

Two brand-related guardrails for Claude customer support chatbots apply. A competitor mention filter maintains brand focus by keeping the chatbot from mentioning any competitor's products or services. The developer implements it so that a wide-foot question leads to the brand's own range.

Measures that increase output consistency address the voice. Their purpose is to prevent Claude from changing style or going out of character, even during long, complex interactions like this one. Claude can be instructed to consistently represent a brand's tone and values, so the coach persona belongs in the prompt, and testing should include long conversations.